Zapier for Customer Support is a Claude marketplace plugin whose listed tasks go beyond drafting replies. It can escalate bugs to GitHub, GitLab or Shortcut. It can also flag urgent tickets in the support queue, and it can send a daily ticket digest. The plugin works with queues held in Zendesk, Freshdesk, Help Scout, Intercom and Front.